**"No tab available"**

"No tab available" is an error in Claude Code's Chrome integration, the feature that lets Claude control a browser through the Claude in Chrome extension. It appears when Claude tried to act before a browser tab was ready. The fix is to ask Claude to create a new tab and retry, for example:

```text
Create a new tab and try that again
```